**After a reorg, our Azure subscription belongs under a different Anthropic organization. Can the new team just link it too and let the old link lapse?**

No. A linked cloud account is an AWS account, Google Cloud project, or Azure subscription that you've proved you administer, so that your organization's Anthropic programs can apply where you use Claude. Each one can be linked to a single Anthropic organization at a time, so the new team can't add a second link alongside the first. Your teams also can't drop the old link themselves. Unlinking an account and moving it to another organization are both actions that only Anthropic can take, so this move has to go through Anthropic.